Ahead of a company's earnings report, an analyst can gather consensus estimates, recent guidance, analyst sentiment and key things to watch in one structured document, with every item coming from S&P Capital IQ. The README example for this is "Give me an earnings preview for Salesforce." The request goes to the Earnings Previews skill of the S&P Global Plugin, which depends on a subscription to the S&P Global LLM-ready API.